Approving or returning an expense without leaving Claude is possible for managers and approvers whose company spending runs through Payhawk. Before deciding, they can view everything waiting on them and examine a given expense alongside its documents and its policy context. The Payhawk plugin, listed in the Claude marketplace to bring spend management into Claude, supplies this approval workflow.